**Q: We run Claude Desktop on 3P against Amazon Bedrock. In Auto mode, who decides whether an action is too risky, and does anything about my session leave the machine for that?**

A safety check makes that call. It reviews Claude's actions in Auto mode and blocks the ones it judges risky. Sessions in Claude Desktop on 3P ask your model provider for this review, so some information does leave the device: each request that asks for the review describes the session to the provider, with details such as folder paths and a user name.

Claude Code, which runs Claude Desktop's sessions, also has a built-in safety check for actions that the provider doesn't review. That built-in check ends for all organizations on February 16, 2027, at 10 AM Pacific Time (18:00 UTC).